# Decision guide: matching a Claude Code Chrome error to its cause

Claude Code automates a browser through the Claude in Chrome extension, and `/chrome` is the Claude Code command that shows the connection status and offers a reconnect option. The wording of an error tells you where to look.

**Does `/chrome` list the extension as "Not detected"?** The extension is missing or disabled. Go to `chrome://extensions` and install or enable it.

**Is the message "No tab available"?** Claude acted before a tab was ready. Ask Claude to create a new tab and retry.

**Is it "Receiving end does not exist"?** The extension's service worker went idle. Run `/chrome` and choose "Reconnect extension".

**Is it "No browsers are connected"?** Two explanations are possible. Either Chrome isn't open with the extension signed in to the same claude.ai account and organization as Claude Code, or Claude Code can't reach `bridge.claudeusercontent.com`. Confirm that Chrome is open and the sign-in matches first, and only then check that your network allows Claude Code to reach that host.

**Is it "Browser extension is not connected"?** Consider three candidates:

| Candidate | Where the problem is |
| - | - |
| Extension isn't installed and running | Chrome |
| Extension uses a different claude.ai account or organization than Claude Code | Sign-in |
| Organization's IP allowlist rejects the connection to `bridge.claudeusercontent.com` | Network policy |

Verify that the account and organization match, restart Chrome and Claude Code, then run `/chrome` to reconnect. If the error continues in an organization that uses IP allowlisting, look at the third candidate.